Medium and Low are the two milder levels in the severity calibration of vendor-agreement-review, a skill in Anthropic's commercial-legal plugin. 🟡 Medium describes a term inside the playbook's fallback range but short of the team's standard position. The guidance is to push in the first round and accept it if it is the last open item. 🟢 Low describes a term the playbook explicitly tolerates or a purely stylistic deviation, with the guidance "Note it, don't spend capital."